How does Claude decide that a custom skill, a folder of instructions built around a `SKILL.md` file, applies to a request? It reads a short statement in the file's frontmatter that covers both the skill's job and the situations that call for it. The Agent Skills specification caps that statement at 1,024 characters. An author writes it in the required `description` field, as in this line from a skill for Acme's branding:

```yaml
description: Apply Acme Corp brand guidelines to presentations and documents, including official colors, fonts, and logo usage.
```